**Telling MCP clients what shape of data a Python tool returns**

Clients of a Model Context Protocol (MCP) server learn the shape of a tool's result from that tool's output schema. With the Python MCP SDK (2.4.0 or higher), you declare the shape as a Pydantic model and give each field a description, so that anyone reading the schema knows what the field means. The SDK generates the schema from the model named in the tool's return type. The weather server tutorial does this with two `BaseModel` classes, `Alerts` and `Forecast`.

```python
class Forecast(BaseModel):
    """The forecast for a location."""

    latitude: float = Field(description="Latitude the forecast is for")
    longitude: float = Field(description="Longitude the forecast is for")
    periods: list[Period] = Field(description="The forecast periods, soonest first")
```

The matching tool declares `-> Annotated[CallToolResult, Forecast]`.